After logging a failed inspection in the morning, a plant manager opens the quality overview and wonders whether it reflects only that one defect or everything still on the books. With the claude-for-manufacturing plugin, the overview is the Quality Register dashboard, and it consumes rows shaped by the quality register record contract. Every run that writes a row causes the dashboard to be rebuilt from every row, so the manager sees the whole register as of the latest write.

The plugin calls a sequence of skills joined by handoffs a chain, and this record serves two of them. Chain 2 runs from inspection to CAPA (corrective and preventive action). Chain 5 runs from a supplier escape to an alternate source.